**Q: Which params struct do I pass when removing a plugin from our organization with the Anthropic Go SDK? `Get` and `Update` both want one, so I expected delete to need one too.**

A: You pass none. In anthropic-sdk-go, `client.Organization.Plugins.Delete` accepts just a `context.Context` and the plugin ID as a string, which sets it apart from `Get` and `Update` on the same resource. The method sends DELETE /v1/organizations/plugins/{plugin_id}. Its return type also differs: you receive `*anthropic.DeletedPlugin` and an `error`, and not the `*anthropic.Plugin` that `Get` and `Update` return.

```go
// client is your SDK client
deleted, err := client.Organization.Plugins.Delete(ctx, pluginID)
if err != nil {
	return err
}
```